**Once I add `configs` to the browser use tool, does it replace the defaults? I'd hate to list every action just to change a few.**

It doesn't replace them. In the `browser_toolset_20260801` entry on the Claude API, `configs` holds only the members (individual browser tools) that you want to change, and every member you omit keeps its default. Suppose your executor, the code that carries out Claude's browser calls, implements console reads but not low-level pointer or key-hold control. Four keys describe that:

```json
{
  "type": "browser_toolset_20260801",
  "configs": {
    "read_console": { "enabled": true },
    "left_mouse_down": { "enabled": false },
    "left_mouse_up": { "enabled": false },
    "hold_key": { "enabled": false }
  }
}
```

`navigate` and `screenshot` stay on without being mentioned, and `file_upload` stays off. Your executor should still answer a call to a disabled member with an error result.